Getting an Agent Battle participant from a newly cloned repository to the `▸ ready` state means installing dependencies and bringing up a Minecraft server, a bot and a relay, ideally without the participant debugging anything by hand. In Anthropic's cwc-workshops repository on GitHub, that job is handed to Claude through a Claude Code command whose instructions also ask it to adjust to the quirks of each machine. The command is `/cwc-setup`, stored at `agent-battle/.claude/commands/cwc-setup.md`.